# Troubleshooting Claude artifact invitations

These entries cover invitations to Claude artifacts sent by email, a beta feature.

**An invitation arrived that I didn't expect.**
Sign in to Claude with the email address that received the invitation. Then either click "Report this invitation" in the email or click "Didn't expect this? Report this invitation" on the invitation page. A report made this way has two effects: the invitation is declined, and further invitations from that person are blocked. The sender isn't notified.

**I reported an invitation, but it can still be accepted.**
Check which address you were signed in with. When it differs from the address the invitation was sent to, you report from the invitation page, and the outcome is narrower. The report blocks that person's invitations to the account you were using, but it leaves this invitation undeclined, so accepting it remains possible. Declining through a report requires signing in with the address that the invitation went to.

For example, suppose an invitation reaches your work address while your browser is signed in to a Claude account under your personal address. Reporting from there blocks the sender's invitations to the personal account, and the invitation to the work address stays open.

**I accepted an invitation and now can't find the artifact.**
Search your mail for the invitation and open its link again. Once the artifact is on screen, bookmark it so that you can return without the email.